A recruiting startup's product uses Claude in three places: it sorts incoming résumés into categories, condenses interview notes, and runs an agent loop that schedules calls. The lead engineer has started a spreadsheet meant to roll all of this into one quality score.

That plan should be narrowed. An eval, meaning a set of inputs, a way to run the app on them and a way to grade the outputs, should cover one flow of a Claude app. The classifier, the summarizer and the agent loop need different inputs and different grading, so a grand unified benchmark is the wrong goal. One app can easily hold ten things worth evaluating.

The engineer picks by asking which feature needs a number first. If that is résumé sorting, the eval covers résumé sorting alone, and the other flows get separate evals.